Most recipe lines load fine in a meal-kit company's usage report, but the oldest one fails every time, even though its identifier was copied correctly. That line's work lives in a classic project.

The report calls `GET /v1/compliance/apps/sessions/remote`, the Compliance API's list of sessions that run in the cloud. Its `project_ids[]` filter takes only the IDs of projects in the new projects experience. A classic project's ID returns a 400 `invalid_request_error`:

```text
project_ids[] does not take this kind of project yet. Each session names its project in claude_project_id.
```

For that project, the developer lists sessions without `project_ids[]` and does the matching in the client, in Python for example:

```python
matches = [s for s in sessions if s["claude_project_id"] == project_id]
```

Here `sessions` holds the sessions collected from the unfiltered list. That list leaves out some sessions, so the report should not present its matches as guaranteed complete.